**When did the Workbench in Anthropic's Console start handling prompts with tools? I recall having to write a script just to try out a tool.**

Anthropic added support for tool use in the Console Workbench on November 20, 2024. Tool use is the Claude capability in which you provide tools that Claude can call, and the Workbench is the part of the Console for working on prompts. Your memory of scripting those experiments fits the period before that date, when this support had not yet been added to the Workbench. The change shipped on the same day that the Messages API's rate limits were updated.